The CoSens plugin for Claude includes five hooks, each listed with the moment at which it runs. PreCompact runs before a conversation is compacted. PreToolUse runs before a tool call. SessionStart runs when a session starts. Stop runs when Claude finishes responding. UserPromptSubmit runs when a prompt is submitted.